"Oldest first" trimming has a unit larger than one block in some turns. Say an assistant turn on the Claude API returned three thinking blocks back to back, and a trimming routine wants to remove just the first. That split is not permitted, because blocks with nothing else between them in a turn are checked together on replay. The routine removes all three or none. This all-or-none rule belongs to preserved thinking, the API's verification of thinking blocks that a client sends back.